`BotConfig` is a C++ struct in the Zoom plugin's Meeting SDK Bot (Linux) guide that holds two retry strategies. Join retries, used while waiting for the owner to be present, default to 5 attempts at a constant 60-second interval. Mid-meeting reconnection after network failures defaults to 3 attempts with exponential backoff, meaning the delay doubles from a 2-second base: 2s, 4s, 8s.

```cpp
int join_retry_attempts = 5;
int join_retry_interval_ms = 60000;
int reconnect_max_attempts = 3;
int reconnect_base_delay_ms = 2000;
```